`anthropic.AnthropicBetaInlineTools2026_09_15` is the Anthropic Go SDK constant for the `inline-tools-2026-09-15` beta. The tool runner's methods for changing tools mid-conversation (`AddTools`, `AddToolParams`, `RemoveTools`, `RemoveToolsByNames`) depend on it, and the runner does not add it automatically. List it in `Betas` when creating the runner, then change tools while iterating over messages:

```go
runner := client.Beta.Messages.NewToolRunner([]anthropic.BetaTool{readFileTool}, anthropic.BetaToolRunnerParams{
	BetaMessageNewParams: anthropic.BetaMessageNewParams{
		// ...
		Betas: []anthropic.AnthropicBeta{anthropic.AnthropicBetaInlineTools2026_09_15},
	},
})

for message, err := range runner.All(ctx) {
	// ...
	if db.JustConnected() {
		runner.AddTools(dbQueryTool)
	}
	if db.JustDisconnected() {
		runner.RemoveTools(dbQueryTool)
	}
}
```